**Changes that have shown seconds but never faced the eval**

A change to a Claude API workload that was only timed on a single request, or sized from logs, has shown seconds only. A measured latency search gives any such change still untested, and any change omitted from the combinations it tried, one run on top of the chosen result. Helpful ones are adopted, and since that produces a new result, the check repeats once on it. These additions run in the passes of the stage "Remove each kept change once".